Checking the Compliance API Activity Feed today may not reveal a view of your data that someone at Anthropic made yesterday, because an event can lag the access by as much as 2 business days. A newly activated Claude Platform workspace has a shorter wait of another kind, since recording begins within 2 hours of the feature turning on. Both timings belong to Access Transparency, whose records are the `anthropic_access` events.